`GET /v1/organizations/academy/enrollments` is the Admin API endpoint for Claude Academy enrollments.

```
GET /v1/organizations/academy/enrollments
```

The endpoint is read-only, so software that calls it can retrieve enrollment records but cannot change them. Eligible Claude Enterprise organizations use it to read their current members' enrollments, status, and completion dates for courses that count toward the organization.